`{type: "agent", id, version: N}` is the pinned form of the agent reference in Claude Managed Agents session creation. It ties the session, a stateful interaction with an agent, to one known-good configuration for reproducibility. In the Python SDK:

```python
session = client.beta.sessions.create(
    agent={"type": "agent", "id": "agent_abc123", "version": 3},
    environment_id=environment_id,
)
```

Dropping `version` from the object, or passing the plain string `agent="agent_abc123"`, resolves instead to whichever version is latest when the session is created.